Version 3.3.0 is the minimum Anthropic Java SDK release for looping straight over a Claude Managed Agents event stream. A project that opens the stream with `client.beta().sessions().events().streamStreaming(session.id())` and wants a plain enhanced for loop should check its `anthropic-java` dependency first. From 3.3.0 onward, the code can be written as `for (var event : stream)`. The Maven declaration below uses 3.24.0, which meets the requirement.

```xml
<dependency>
    <groupId>com.anthropic</groupId>
    <artifactId>anthropic-java</artifactId>
    <version>3.24.0</version>
</dependency>
```